**Every Monday somebody asks me why a number on the dashboard dropped, and I spend the morning digging. Could the Claude for commerce merchant agent take that question, and is it safe to let it query our data?**

Explaining performance is one of its jobs. The merchant agent in the open-source Claude for commerce blueprint can tell an operator why a metric moved, which segment was behind the move, and how the business is pacing against a comparable period.

Querying is handled by an optional piece called the analysis delegate. Its queries are read-only, so they do not modify your data, and they run under a budget that limits both time and size. The blueprint's retail example shows the delegate working over a SQL view.